**I've been trying agent teams in Claude Code and would like to change how the teammates show up, just for today's session. Do I have to edit my settings file?**

No editing is needed. Pass the `--teammate-mode` CLI flag, which sets how agent team teammates display and overrides the `teammateMode` setting for that session only:

```bash
claude --teammate-mode auto
```

The flag accepts four values: `in-process`, `auto`, `tmux`, and `iterm2`. The default is `in-process`. Because the override is limited to the session you launch with the flag, your saved `teammateMode` setting stays as it is.